# Code review: a `checkout` hook that makes an existing branch look missing

**Context.** A team runs a Claude Code self-hosted environment (public beta, Team and Enterprise plans). Its runner, the process that hosts sessions, uses a `checkout` hook in place of its own clone. Sessions fail with `couldn't find remote ref`, and the branch named in the error is present on the git host under that exact name. The hook contains this line:

```bash
git fetch origin release-old
```

**Comment 1.** The ref is hard-coded. When `release-old` is gone, git prints `couldn't find remote ref` to stderr, the hook exits non-zero, and the session fails with that text. The runner supplies the revision the session asked for in `CLAUDE_RUNNER_REPO_REF`:

```bash
git fetch origin "$CLAUDE_RUNNER_REPO_REF"
```

Verify as well that `origin` is the right remote. The variable is empty when the hook runs on resume for a repository added mid-session, so handle that case.

**Comment 2.** The author suggested deleting the hook. The runner would then fetch the branch itself. If a `--git-host-rewrite` applies to this repository, the host it rewrites to needs the branch under an identical name, and someone must push it there when it's absent.

**Comment 3.** Searching the host first was correct. For this error, for `couldn't be found in the remote repository`, and for the pre-v2.1.314 wording `no longer exists on the remote`, a branch that really is absent gets pushed if it never was, or restored from its pull request if a merge removed it. Retries repeat the failure until the cause is fixed.

**After the fix is deployed.** Send the failed session a new message, or open a new session from a pushed branch.